**`recommended_model` names a model in one case only**

`stop_details.recommended_model` is filled in for a single no-retry cause in server-side fallback, the Claude API beta (header `server-side-fallback-2026-07-01`) that retries a refused request on another model. When the fallback model was rate limited or overloaded, the field names that fallback model. It holds `null` when a workspace rate limit of 0 blocked the fallback model, the refusal's category is excluded, default routing had no model for the category, a tool-use block was open in a stream, or a compaction summary was declined.